**`deepgram.listen.live` in the Zoom RTMS Deepgram example**

`deepgram.listen.live` is the call that opens a live transcription connection in the Deepgram example of the Zoom plugin's RTMS skill (anthropics/knowledge-work-plugins). The `deepgram` object comes from `createClient` in `@deepgram/sdk`, given the key in the `DEEPGRAM_API_KEY` environment variable. The options choose the `nova-2` model and English, and turn on `smart_format` and `punctuate`.

```javascript
import { createClient } from "@deepgram/sdk";
const deepgram = createClient(process.env.DEEPGRAM_API_KEY);

const connection = deepgram.listen.live({
  model: "nova-2",
  language: "en",
  smart_format: true,
  punctuate: true,
});
```